**Issuer URL and Tenant ID in manual setup**

**Issuer URL** and **Tenant ID** are the two values exchanged by hand when a connector doesn't support express admin setup for Enterprise Managed Auth (Claude Team and Enterprise plans). The builder registers the issuer URL in the test workspace, the tenant in their own product. For **Claude-issued** assertions, Claude's auto-connect setup displays the **Issuer URL** to copy. If the product uses a workspace ID, it is entered in the setup's **Tenant ID** field.